Noor oversees test rigs at an electronics manufacturer, and she wants the Linux hosts and the engineers' laptops on exactly matching versions. Her idea was to stage next month's Claude Desktop host programs early so that the servers would be ready before any laptop updated.

That staging isn't possible: a release's programs can't be installed ahead of the release. For hosts with a preinstalled remote server and Claude Code (`sshHostProgramsPreinstalled`), the fitting measure is to hold device updates. Holding is called for when hosts must run the same versions as the devices, or when devices run a Claude Desktop version earlier than 19.39161.1. If a device updates before a host has programs that the new release accepts, it can't connect to that host or reach work already running there.

Noor sets `disableAutoUpdates` to `true` and distributes releases herself. Devices get no updates, security fixes included, until she does.